**`form-action` and the Claude button**

`form-action` is a Content Security Policy directive that matters when a Claude button submits a form. The Claude button starts sign-in or Linked billing in Claude Platform OAuth (beta). If it is built as a submit button and the site's policy has a `form-action` directive, `https://auth.claude.com` must be added to that directive, because the app's route redirects there. A directive that listed only `'self'` would become:

```text
form-action 'self' https://auth.claude.com
```